`cacheControl` is the key that marks a block for prompt caching in the Anthropic PHP SDK. To cache a system prompt, pass `system:` as an array of text blocks and set `cacheControl` on the last one. The idiomatic style is array-shape syntax with camelCase keys.

```php
$message = $client->messages->create(
    model: 'claude-opus-5-6',
    maxTokens: 16000,
    system: [
        ['type' => 'text', 'text' => $longSystemPrompt, 'cacheControl' => ['type' => 'ephemeral']],
    ],
    messages: [['role' => 'user', 'content' => 'Summarize the key points']],
);
```